"Weaknesses for Simplified Mapping of Published Vulnerabilities" is the name of the CWE-1003 view in MITRE's Common Weakness Enumeration (CWE) catalog. Entries of this view are the target of a mapping from CWE identifiers, and the titles of those entries are carried along with it. The software that holds this mapping and these titles is Anthropic's Claude Security plugin for Claude Code, which states the arrangement in its NOTICE.md file.